`"type": "agent_toolset_20260401"` marks an object in an agent's `tools` list as the built-in Claude Managed Agents toolset. Two more keys sit beside it. `default_config` is an object of toolset-level settings, and `configs` is a list with entries for individual tools, each identified by `name`. This Python entry enables the toolset under the `auto` permission policy and turns off both web tools:

```python
tools=[
    {
        "type": "agent_toolset_20260401",
        "default_config": {"enabled": True, "permission_policy": {"type": "auto"}},
        "configs": [
            {"name": "web_fetch", "enabled": False},
            {"name": "web_search", "enabled": False},
        ],
    },
]
```